Does the June-dated header still meet the beta requirement for redeeming a Claude refusal's credit token, now that a July-dated one exists? It does, on each platform that supports fallback credit, the Messages API beta for cheaper retries of refused requests on another model. From the Claude API to Amazon Bedrock and Microsoft Foundry, the header options include both `fallback-credit-2026-07-01` and the earlier value, `fallback-credit-2026-06-01`.